**Appended the Haiku block and now my prompt repeats itself**

*I pasted Anthropic's Haiku coding block under the standard advisor timing and advice blocks. Lots of duplication. Did I do it wrong?*

Yes: delete the two standard blocks. For the advisor tool (beta), where an executor model consults a stronger advisor model, the Haiku coding block is a substitute, used when a Claude Haiku 4.5 executor runs predominantly coding or write tasks. The repetition appears because the block already includes its own guidance on when to call the advisor and how to weigh the advice. It then closes with two more paragraphs: an instruction to call the advisor for design, architecture, and risk questions, and a Hard rule requiring a consult before the first `write_file`, `edit_file`, or state-changing bash call.